**Capping the number of service accounts fetched**

Every item is fetched when the Anthropic Terraform provider's `anthropic_service_accounts` data source is given no limit. A configuration that wants a ceiling on the count supplies a number through an optional argument, `max_items`. Two cases produce the full list: leaving that argument unset, or giving it the value 0. The following block therefore retrieves all items.

```hcl
data "anthropic_service_accounts" "unlimited" {
  max_items = 0
}
```